**Q: A colleague told me Zoom events arrive faster over a WebSocket than through a webhook. Is that true?**

Your colleague matches the comparison in the Zoom plugin guide "Retrieve Meeting Details and Subscribe to Events," part of the `anthropics/knowledge-work-plugins` repository. It rates Zoom WebSockets as lower in latency because they use a persistent connection, which in the guide's example goes to `wss://ws.zoom.us/ws`. Webhooks, which deliver events to an endpoint URL that you provide, are rated higher in latency because each event is a new HTTP request. Consistent with that rating, the guide lists "Lower latency than webhooks required" among the reasons to choose its REST API + WebSockets pattern.